Picture `claude-opus-5-6` with all its quick tasks done and one slow custom tool call still marked `status: "running"`. If it has news for the user, it can deliver that and end its turn, which doesn't end the work. If it has none, repeated polling and an empty turn are both poor options. Async tools on the Claude Messages API (Claude Opus 4.8 and newer) supply a third: Claude calls a tool that your application leaves unanswered until the result is ready. That is the wait tool, declared in `tools` with type `wait_20261101` and name `wait`.